Sixty to 90 minutes is how long, by the Claude for Manufacturing plugin's own account, somebody at a plant spends putting together a report by hand ahead of the morning production meeting. The plugin claims that every plant holds such a meeting and that the report is the same each time, drawn from the same four or five exports. The figure comes from the file for the `daily-production-report` skill, which produces that report.